Humans are the bottleneck in developing long, complex agents, according to engineering lead Jack Hayford, and so the feedback loop should be automated. His team limits the human role to one final question: did the agent investigate better with a new tool, or not? Everything earlier is handled by agents. The investigating agent reports which missing tool would have helped, and a separate coding agent writes that tool and creates a test scenario for it. Anthropic's July 22, 2026 article describes this loop for Outtake's Recon Agent.